**Questions and answers: margins, growth and returns in earnings-preview-single**

The earnings-preview-single skill in the S&P Global plugin, found in Anthropic's financial-services GitHub repository, defines the formulas that Claude applies in Phase 6 to the raw data collected earlier.

*How are margins worked out?*
Both margins are per-quarter percentages. Gross margin is gross_profit / revenue, and operating margin is operating_income / revenue.

*What does year-over-year (y/y) revenue growth compare?*
It sets a quarter against the same quarter one year earlier: (current quarter revenue − year-ago quarter revenue) / year-ago quarter revenue. The skill's sample for ticker D has revenue of 3810000000 in Q3 2025 and 3486000000 in Q3 2024, which gives +9.3%.

*Is earnings per share (EPS) growth treated differently?*
The logic is identical, with one exception. A negative base-period EPS produces the label "n.m." in place of a percentage.

*How does segment growth find its base?*
Each segment is matched by name to its row for the year-ago quarter in `segments.csv`. A Q3 2025 row for Dominion Energy Virginia, for example, pairs with the Q3 2024 row of that name. Where no such row exists, the entry reads "y/y not available".

*Which starting point do stock returns use?*
For year-to-date (YTD), 1-year, 30-day and 90-day returns, Claude is instructed to locate the common first date across all tickers in `prices.csv` and to compute returns from it. In the skill's sample output, D at +17.6% and DUK at +13.0% both carry `base_date=2025-02-19`.